**`updates.assigneeUserId` in TestDino's manual-run tools**

`updates.assigneeUserId` is the field that names the assignee in TestDino's manual-run tools. Although its name mentions a user ID, the `testdino-manual-runs` skill in the TestDino plugin states that it "can be a user ID or email address." Assigning a case in a manual execution run is done with the `update_run_test_case` tool, and one of the skill's sample requests uses the email form:

```text
assign TC-156 in RUN-12 to alice@example.com
```